Marcus, an Owner at a hospital supplier on a Claude Enterprise plan, labels teams with internal codes like "ops-proc-emea." He wants to keep that code for admin work, but colleagues picking whom to share a project with should see "Procurement Europe." A group with a display name does both.

In Organization settings > Groups, he clicks "Add group" and enters the code as the Group name. He then types "Procurement Europe" as the optional Display name, which replaces the group name on in-product surfaces like the project sharing picker. Left blank, the group name is used instead.

Two more steps are optional: choosing custom roles to assign, and using Visibility settings to decide who can discover the group, share with it, and see its members. He searches for and adds members ("Add all members" would add everyone in the organization) and clicks "Add group" to finish.